Whether a change to a business process paid off can be gauged by how much time is saved per cycle, how far the error rate falls, how much cost is saved, and how much employee satisfaction improves. Those four measures form step 4, "Measure Impact", of `process-optimization`, the skill for analyzing and improving processes in Anthropic's Operations plugin on GitHub (anthropics/knowledge-work-plugins).